`/overdue-invoices` is one of the commands included with Windsor.ai for Finance, a Claude plugin made by Windsor.ai. It lists invoices that are unpaid and overdue, drawing on QuickBooks or Xero, and arranges them by customer and by age.

```
/overdue-invoices
```